**What JSON unbinds `Ctrl+J` in the Claude Code chat input**

To keep `Ctrl+J` from starting a new line in the Claude Code VS Code extension (2.1.309 or later), map the key to `null` in the chat context. If you have no keybindings file yet, these contents are complete:

```json
{ "bindings": [ { "context": "Chat", "bindings": { "ctrl+j": null } } ] }
```

If you already have one, find the entry with `context` set to `Chat`, creating it when it is missing, and put `"ctrl+j": null` in that entry's `bindings` object. The file is `~/.claude/keybindings.json`, or `keybindings.json` in the `CLAUDE_CONFIG_DIR` directory when that variable is set. Finish with **Developer: Reload Window**.